Suppose the grader reports `failed` because a task description and its rubric contradict each other. The developer can fix the rubric and send a corrected `user.define_outcome` to the same Claude Managed Agents (beta) session, or first discuss the problem with the agent in a conversational turn. Creating a replacement session is unnecessary. Any terminal result leaves the session reusable, and it keeps its history from one chained outcome (rubric-graded goal) to the next.